`validate_file_uploads`, `send_file_content`, `file_upload_max_bytes` and `file_upload_verdict_timeout_ms` are file-validation fields on the `inference_hooks_config_updated` activity in the Claude Compliance API (`GET /v1/compliance/activities`). In order, they record whether Inference hooks validate file uploads, whether the organization's endpoint gets file content as well as metadata, the validation size limit in bytes, and the milliseconds an upload waits for the verdict. On a save, each is null or absent when the save left the setting out and it is not available to the organization. On the record written when Inference hooks was turned on, which sets `enabled` to false, each is null or absent unless file validation was on.